**Q: I assume the full On-Call Kit handoff document lists open items oldest first. True?**

No. The `handoff` skill in Anthropic's On-Call Kit ranks open items by "will this page you?", not by age.

Before that list, the full doc covers each incident in three parts. "What happened" is one fresh-reader sentence with links. "What it means" says whether it is a pattern or a one-off and whether there is systemic risk. "What you should do" is nothing, monitor, or action, with the action named.

Preventable repeats are called out as playbook gaps, with proposed amendments to the kit's reference files. That follows rule 9 of the kit's standing rules: fix the playbook, not just the incident.